Plugging a Cardputer, Cardputer-Adv or CoreS3 into a Windows PC calls for no driver download. These ESP32-S3 boards use native USB and appear as composite USB-CDC devices served by drivers that Windows already includes. Older M5Stack boards differ: Basic, Fire, Core2 and StickC connect through a USB-UART bridge, and their driver has to be installed by hand since WCH offers no winget manifest. The m5-onboard skill in Anthropic's cwc-makers plugin identifies that manual install as the CH9102 driver.